**Does the GitLab token for claude.ai plugin sync have to be a personal one? I'd prefer not to tie it to my own account.**

It doesn't. A group or project access token is accepted just like a personal access token. What matters is reach: the token has to be able to read the marketplace project (the one listing your organization's plugins) plus any plugin source projects on the same GitLab host. If your marketplace points to plugins kept in other projects on that host, make sure the token covers those too.

Create it in GitLab first, because an Owner needs it when adding the GitLab configuration at **Organization settings > Git providers** on claude.ai. GitLab configurations are in public beta.